**Controlling extended thinking in the Python Agent SDK**

Code that caps thinking blocks with `max_thinking_tokens` on `ClaudeAgentOptions` relies on a deprecated option. The current way to control extended thinking in the Python Agent SDK is to pass a `ThinkingConfig` value as `thinking`. If both options are present, `thinking` wins. The effort level for thinking depth has its own setting: an `EffortLevel` value given to the `effort` option.